**Fact sheet: prompt-cost figures for Claude apps, with their conditions**

Each figure below describes how prompt wording affected cost in a Claude-powered app. All but the last come from representative benchmark evals. Use them to anticipate results, then measure on your own eval.

- **About one third.** This is the share of per-case cost that one extra tool round added in a measured decomposition. In the same breakdown, longer but inert prompt text cost next to nothing, provided it was cached.
- **+48% and +39%.** These are the per-case increases caused by "verify twice" and "be maximally thorough", respectively. Their combined cost was roughly double that of all remaining measured cost-adding patterns.
- **17 of 20, and zero.** Transcript counts showed a plan-file instruction being acted on in 17 of 20 runs, while a forced-reasoning ritual in the same case was never engaged. The contrast is why engagement is assessed one instruction at a time.
- **Within 2%.** A two-cell ablation is a cheap comparison of two eval configurations: the cleaned opener alone, and the cleaned opener plus a suspect block. For the forced-reasoning ritual, the two costs landed within 2% of each other and the held quality gate (the quality metric that must not drop) tied exactly. The ritual was dead weight at the scale that test could detect.
- **About 11%.** One customer reported cutting output tokens by roughly this much through prompting, with quality flat or better. The number is a self-reported practitioner account and was not produced by a benchmark.